# Checklist: per-run fields to inspect before accepting a plugin eval score

The JSON result of `claude plugin eval` in Claude Code lists every run made with the plugin loaded under `cases[].arms.with[]`. Four fields there change how a score should be interpreted.

- [ ] **`error`**: `null`, or the reason for an abnormal end, such as `timed out after 300s`. Grading still covers the output of some of these runs. An API error is the exception to remember: that run is given 0 and is never graded.
- [ ] **`aborted`**: appears only when a mock (a stand-in that answers MCP tool calls) ended the run by way of `expect:`, `abort_when` or the agent-mock call budget. Read its `server`, `tool` and `reason`. The score is 0 even though `error` is `null`.
- [ ] **`skippedPaidGraders`**: `true` means the cost ceiling prevented this run's judge graders from running, which makes the score not comparable.
- [ ] **`pluginHookApprovals`**: needs Claude Code v2.1.327 or later. It shows up when the run recorded calls that a mod in the plugin allowed beyond the run's own permission check. `approved` names the tool of each such call that ran; `refused` names the tool of each one recorded as refused.

Then note three facts about the suite run as a whole:

- [ ] **`claudeVersion`** tells you the Claude Code version that ran the suite, which lets you check it against the v2.1.327 requirement above.
- [ ] **`costUsd`** is the estimated list-price cost with judge calls counted in.
- [ ] **`durationSeconds`** is the elapsed wall-clock time in seconds.